**Telemetry destination permissions on Claude Platform on AWS**

Claude Platform on AWS controls access through AWS IAM, with actions in the `aws-external-anthropic` namespace. A telemetry destination is an organization resource that exports telemetry from workspaces, and its routes live under `/v1/organizations/telemetry_destinations`. Seven actions manage the destination itself.

| Action | Method | Path after the base route |
| --- | --- | --- |
| `CreateAccountTelemetryDestination` | `POST` | (collection) |
| `ListAccountTelemetryDestinations` | `GET` | (collection) |
| `GetAccountTelemetryDestination` | `GET` | `/{id}` |
| `UpdateAccountTelemetryDestination` | `POST` | `/{id}` |
| `DeleteAccountTelemetryDestination` | `DELETE` | `/{id}` |
| `TestAccountTelemetryDestination` | `POST` | `/{id}/test` |
| `ListAccountTelemetryDestinationWorkspaces` | `GET` | `/{id}/workspaces` |

All seven are account-scoped. Naming a workspace ARN as the resource has no effect on them, so a policy statement uses `Resource: "*"`. The only telemetry actions outside this rule are `AddTelemetryDestinationWorkspace` and `RemoveTelemetryDestinationWorkspace`.

Those two apply to the workspace named in the route `/v1/organizations/telemetry_destinations/{id}/workspaces/{workspace_id}`, with `POST` for adding and `DELETE` for removing. They work only on a destination whose **Workspaces** option is **Selected**. When a destination uses an **All except** list, editing that list falls under `UpdateAccountTelemetryDestination`.

The reach of a destination explains why create and update need care. One destination can export telemetry from every workspace in the organization, across every region. `CreateAccountTelemetryDestination` and `UpdateAccountTelemetryDestination` therefore belong only with principals trusted with all of that telemetry.